**IP allowlisting and the two kinds of Claude API credential**

IP allowlisting (beta) treats API keys and Workload Identity Federation access tokens alike on the covered Claude Managed Agents (beta) endpoints: a request with either one is rejected if its address is unlisted. A leaked key or token therefore becomes much harder to use on those endpoints. The allowlist should not be relied on to contain an agent that itself holds a Claude API key or Claude API access token. Keep both away from the agent, even in a vault, the Managed Agents store for credentials. For Managed Agents, the feature works only on the first-party Claude API.